# Briefing: Claude apps gateway changes in Claude Code 2.1.295

The Claude apps gateway sits between Claude Code and its upstreams, the services that answer model requests, such as Amazon Bedrock, Vertex, Foundry or the Anthropic API. Claude Code 2.1.295 changed four areas that a gateway administrator manages.

**Routing.** Every upstream gained an optional `models` list. When the list is present, only the models on it are sent to that upstream, and the restriction also holds during failover. One `*` in an entry acts as a wildcard. The Bedrock, Vertex, Foundry and other cloud upstreams also began to support `timeouts.upstream_ttfb_ms`. A value set there limits how long a stream may take to start, and past that limit the request fails over or gets a 502.

**Tracing.** The gateway's `inference` audit event gained `upstream_request_id`, which holds the request ID from Amazon Bedrock, the Anthropic API or another upstream and is meant for support cases. Successful inference responses gained a `request-id` header, so `request_id` in Claude Code telemetry matches the gateway's audit log.

**Token counting on Bedrock.** The `/context` command and large file reads rely on token counts. Behind a gateway on Amazon Bedrock, those counts previously came from a one-token model request. With 2.1.295 the gateway gets them from AWS's CountTokens API, and `bedrock:CountTokens` must be granted to use it.

**Background requests.** These requests moved from the session's model to Haiku 4.5. Where the gateway does not serve Haiku 4.5, they fall back to the session's model.